With a fresh key waiting in Azure Key Vault, the developer of a genealogy storytelling app on Claude Platform is ready to have Claude's stored data encrypted with it. He has the Organization Admin role and has blocked out an afternoon, expecting a self-service switch.

One step comes first, and it involves a person. The capability he wants is customer-managed encryption keys (CMEK), where Anthropic encrypts certain data at rest with a key the customer holds in AWS KMS, Google Cloud KMS, or Azure Key Vault. CMEK is an optional feature, and an eligible organization gets it turned on by reaching out to its Anthropic account team. His role is the right one for setup on Claude Platform, so he sends the request to the account team and schedules the setup work for after CMEK is turned on.